`slab/` and `safeguards-data/slab/` are the two locations to watch after sending test requests for Enterprise Frontier Safeguards (EFS) on Claude Platform. When the platform holds the bucket, new objects under either one mean that the setup works. Real traffic doesn't start right away: the platform waits 10 minutes after the first new object. If nothing appears, there are separate checks to follow for an Amazon S3 bucket and for a Cloud Storage bucket.